**The input approval question for a Claude app eval**

The input approval question is put to the owner of a Claude-powered app once a set of eval cases has been proposed. It accompanies the actual inputs, never a summary of them, and probes three points. First, are these cases representative of what the app really sees? Second, are any obvious cases missing? Third, does the set include cases that don't matter? The owner answers after skimming the inputs themselves.